A customer success manager prepares for every renewal call with the same four steps, and she is tired of spelling them out to Claude each time.

Anthropic's Claude Cowork product guide uses this kind of case to illustrate plugins, with a hypothetical plugin called "Renewal prep". The ritual is to pull the account from Salesforce, check recent Zendesk tickets, skim the last three Gong calls, and drop a briefing in a Google Doc. Without a plugin, she explains that sequence every time. With the plugin installed, she types a slash command followed by the account name:

```
/prep-renewal Acme Corp
```

In the guide's example, Claude then runs the whole chain. The connectors to those apps are already wired up, the format is already defined, and the briefing lands in the right folder.